**What `--set api.token` protects in the MCP Tunnels Helm chart, and what it does not**

`--set api.token="$API_TOKEN"` passes the Tunnels API token to the Helm chart for MCP Tunnels (private beta) on the command line, so the token never has to be written into the values file. That is the limit of its protection. Helm still saves the token in its release history, which lives in Secrets named `sh.helm.release.v1.*`. Kubernetes does not encrypt Secrets at rest by default, which means the token can be recovered from the cluster for as long as it remains unrevoked. Revoke it once the install completes.